**Q: Looking at a config change for Inference hooks in the Compliance API, how can I tell whether enforcement was left on, and whether responses get checked too or just prompts?**

Two fields on the `inference_hooks_config_updated` activity answer this. The Compliance API feed (`GET /v1/compliance/activities`) records that activity when an organization's Inference hooks configuration is created or updated.

The boolean `enabled` says whether Inference hooks enforcement is on after the change, so it describes the resulting state. The string `enforcement_mode` gives the scope of inspection: `prompt_and_response` means both prompts and responses are inspected, and `prompt_only` means prompts alone. This excerpt shows enforcement on, for prompts only:

```json
{
  "type": "inference_hooks_config_updated",
  "enabled": true,
  "enforcement_mode": "prompt_only"
}
```